**Q: Some rows on our routing tab have an empty `cell`. My guess is those work centers aren't in our Plant context. Is that how Claude for Manufacturing fills it?**

Yes, that is how it works. The data-consolidate skill in Claude for Manufacturing fills `cell` on both the routing and operation actuals tabs from the `Machine classes` table, found under `### Machining data` in the `## Plant context` block. The table's `Work centers` column lists the work centers in each machine class, and its `Cell` column names the cell.

A work center that appears in no row of the table is listed in the report with `cell` null. If the table is missing entirely, every `cell` is null, and the report says once that the map is missing from the Plant context.